# Quiz: scope, models and caching for strict tools

Strict tool use makes Claude's tool inputs conform to a JSON Schema on the Claude API. Answer each item before reading the explanation.

**1. A request defines three custom tools. How many times is `strict` written to make all three strict?**

Three times. The flag belongs to an individual tool definition, where it sits at the top level next to `name`, `description` and `input_schema`.

**2. True or false: `"strict": true` goes inside `input_schema`.**

False. It is a neighbor of `input_schema`, one level up from the schema's own contents.

**3. A router picks among `claude-haiku-5-5`, `claude-sonnet-5-5` and `claude-fable-5-2`. Can all three serve strict tools?**

Yes. The supported 5-series models are `claude-haiku-5-5`; `claude-sonnet-5`, `claude-sonnet-5-5` and `claude-sonnet-5-6`; `claude-opus-5`, `claude-opus-5-5` and `claude-opus-5-6`; `claude-mythos-5`, `claude-mythos-5-1` and `claude-mythos-5-2`; and `claude-fable-5`, `claude-fable-5-1` and `claude-fable-5-2`.

**4. Is `claude-mythos-preview` excluded?**

No, it supports strict tool use too.

**5. Of the prompt, Claude's output and the JSON schema, which is cached, and for how long?**

Only the schema, for up to 24 hours since it was last used. The prompt and the output are not stored.

**6. How is the feature classified for zero data retention (ZDR)?**

Its eligibility is "qualified", and restrictions apply to Covered Models.